The `tres-import-contacts` skill in the TRES Finance plugin for Claude Code handles two header problems in an uploaded CSV or XLSX file. If the "Contact Address" column can't be found, the skill treats the file as unusable and reports which columns were found and which are expected. If the first row contains no recognizable column names, it tells the user the expected format and asks them to fix the file.